# Design note: the prompt that makes Claude narrate a slide deck

To turn a slide deck into text with the Claude API, the Claude Cookbook recommends narration: Claude talks through the deck in order, from first slide to last. The method is described as giving Claude the current slide plus its prior narration. The Python sample, which uses `claude-sonnet-5-5`, sends the entire PDF with one prompt and asks for everything in a single message:

```text
You are the Twilio CFO, narrating your Q4 2023 earnings presentation.
The entire earnings presentation document is provided to you.
Please narrate this presentation from Twilio's Q4 2023 Earnings as if you were the presenter. Do not talk about any things, especially acronyms, if you are not exactly sure you know what they mean.
Do not leave any details un-narrated as some of your viewers are vision-impaired, so if you don't narrate every number they won't know the number.
Structure your response like this:
<narration>
<page_narration id=1>
[Your narration for page 1]
</page_narration>
<page_narration id=2>
[Your narration for page 2]
</page_narration>
... and so on for each page
</narration>
Use excruciating detail for each page, ensuring you describe every visual element and number present. Show the full response in a single message.
```

**Role.** Claude speaks as the presenter, here the Twilio CFO.

**Restraint.** Claude is told to stay silent on anything whose meaning it isn't exactly sure of, and acronyms are singled out.

**Completeness.** The prompt explains that vision-impaired viewers will miss any number left unspoken, then demands excruciating detail on every visual element and number of every page.

**Format.** A single `<narration>` block wraps one `<page_narration>` element per page, with ids counting up from 1.

For another deck, adjust the wording to the nature of that deck and keep the structure largely the same.